A game studio's build engineer, Sana, asks Claude Code to compare load times across twenty levels. The results scroll past as terminal text, and she has been taking screenshots to send to the art director, then sending new ones each time the numbers change.

An artifact fits this job. A Claude Code artifact is a live, interactive web page that Claude Code publishes from her session to a private URL on claude.ai, so she can see the output visually or share it instead of reading terminal text. When the session republishes, the page updates in place, which removes the need for a fresh round of screenshots.

Before promising the art director a link, Sana should check her plan, because the sharing options for artifacts depend on it.